**Three Endpoint Types Compared: Sample Size Assumptions in the clinical-trial-protocol Skill**

The clinical-trial-protocol skill, part of Anthropic's anthropics/healthcare repository, varies what a protocol's sample size section (9.2) reports according to the type of primary endpoint. A continuous endpoint is a measurement such as mean change in systolic blood pressure, a binary endpoint is a proportion such as treatment success, and a time-to-event endpoint covers survival or time to progression.

| | Continuous | Binary | Time-to-event (if applicable) |
|---|---|---|---|
| Expected effect | Mean difference between groups, based on 2-3 similar trials | Proportion in control (P1), proportion in treatment (P2), absolute difference (P2 - P1) | Median time in each group and a hazard ratio calculated from the medians |
| Further inputs | Common standard deviation | None beyond the proportions | Accrual period, follow-up period, number of events required |
| Test | Two-sample t-test or ANCOVA adjusting for baseline | Chi-square or Fisher's exact test | Log-rank test |

Continuous and binary endpoints share the same typical settings: two-sided alpha of 0.05, power of 0.80 and 1:1 allocation unless the protocol specifies a different ratio.

The hypotheses for the primary endpoint are set out in Section 9.1. The null hypothesis (H0) typically says that intervention and control do not differ on the primary endpoint. The alternative (Ha or H1) typically asserts a difference in a superiority trial, or that the intervention is non-inferior to control in a non-inferiority trial. Superiority testing is typically two-sided and non-inferiority testing one-sided, with alpha at 0.05 for a two-sided test and 0.025 for a one-sided test.